**Auto mode and loading MCP skills**

Auto mode is a Claude Code permission mode, and it changes how approval works when Claude tries to load an MCP skill, that is, a skill supplied by an MCP server (Claude Code v2.1.331 or later). The auto mode classifier replaces most prompts and makes its decision without reading the skill. Manual mode and `acceptEdits` mode work differently: in those, you see a prompt. An ask rule or the **Restrict to Always ask** option requires your approval even in auto mode.